**"Deprecated and Contradictions Notes" (Zoom plugin, React Native)**

"Deprecated and Contradictions Notes" is a troubleshooting file in the partner-built Zoom plugin for Claude, which lives in the anthropics/knowledge-work-plugins GitHub repository. It belongs to the React Native part of the plugin's Meeting SDK skill, at `partner-built/zoom-plugin/skills/meeting-sdk/react-native/troubleshooting/deprecated-and-contradictions.md`. The file lists six inconsistencies and caveats in Zoom's React Native Meeting SDK wrapper, and it describes them as "Observed from analyzed package/source artifacts". The items cover reference URL naming, SDK wording in the docs, the example app's password prompt, Android bridge fragility, event model limitations, and version and toolchain caveats in the demo docs.